Financial Projections is a part of Growth Outlook in the report template of the initiating-coverage skill, from the equity-research plugin in Anthropic's anthropics/financial-services repository. It has two elements. The revenue build-up is a visual showing how revenue grows from current to projected. The scenario analysis is a table or chart showing Bear, Base and Bull case projections.